A youth theatre with 18 employees wants written rules for using Claude, and its managing director, Tobias, is staring at a blank page. Anthropic offers nonprofits an AI use policy template as a starting point, with a Google Docs version for organizations that have no Claude account yet. Most organizations under 50 staff won't need more than one page, so that template suits Tobias.

His friend Anjali directs a housing charity with 200 staff and wants a fuller document. Larger organizations usually start from one of the two downloadable templates on NTEN's AI for nonprofits resource hub: NTEN's own and ANB Advisory Group's. The hub also has community examples. For either director, the Integration lesson in the AI Fluency for nonprofits course walks through drafting a policy step by step.